Suppose Claude asks for `web_fetch`, which Anthropic runs, in parallel with a tool the application executes, either a user-defined one or an Anthropic-schema client tool like the Bash tool. The Claude API responds right away so the client tool can run first, leaving the fetch unexecuted. Both call blocks, `server_tool_use` and `tool_use`, are in the response, but the server call has no result yet. This mixed server and client tool turn ends with the stop reason `"tool_use"` instead of `"pause_turn"`.